A pull request is due in an hour, and Wei has learned that the newest version of his company's `formatter` plugin for Claude Code fixes the bug that is blocking him. He needs that single plugin updated right away and has no wish to touch the others.

Claude Code offers two ways to update one plugin on demand. During a session, he can run `/plugin`, open the plugin on the **Installed** tab, and select **Update now**. From the shell, the command takes the form `claude plugin update <plugin>@<marketplace>`, where the part after `@` names the marketplace the plugin came from. For the `formatter` plugin from the `your-org` marketplace, he runs:

```bash
claude plugin update formatter@your-org
```